**Q: Loaded the Zoom Video SDK with a plain script tag, no bundler. Where's `ZoomVideo`?**

It isn't exported under that name. The CDN build of the Zoom Video SDK for Web exposes a global called `WebVideoSDK`, not `ZoomVideo`, and you must go through its `.default` property. The Zoom plugin for Claude, partner-built and hosted in anthropics/knowledge-work-plugins, shows the pattern in its web reference:

```javascript
const ZoomVideo = WebVideoSDK.default;
const client = ZoomVideo.createClient();
```

After that assignment, the rest of the quick start (init, join, then the media stream) is written the same way as in the NPM version.